**Pairing each tool call with its output in a transcript**

*New here. I expected a "tool" role, but I only see `user` and `assistant`.*

Claude Compliance API local session transcripts (Claude Enterprise, sessions on users' machines) use just those two roles. The call is a `tool_use` block inside an assistant message, and its `input` is a JSON-encoded string rather than an object:

```json
{"type": "tool_use", "id": "toolu_01AbCdEfGhIjKlMnOpQrSt", "name": "Read",
 "input": "{\"file_path\":\"tests/auth_test.py\"}", "truncated": false}
```

The output is a `tool_result` block inside a user-role message, with `content` as an array of `text` entries:

```json
{"type": "tool_result", "tool_use_id": "toolu_01AbCdEfGhIjKlMnOpQrSt", "name": "Read",
 "is_error": false,
 "content": [{"type": "text", "text": "def test_login_expiry():\n    ..."}],
 "truncated": false}
```

Match the result's `tool_use_id` to the call's `id`.